**I'm writing my first Zoom Team Chat bot and wondering whether it needs a database at all. When is it worth storing state?**

The Zoom plugin, a partner-built Claude plugin in the GitHub repository anthropics/knowledge-work-plugins, addresses this in the database integration example of its team-chat skill. It advises storing state in three situations. The first is when the bot runs multi-step workflows. The second is when it handles approvals. The third is when it links Zoom users to internal system users, meaning the user records in your own systems. The example calls a bot that keeps such data a stateful bot. If your bot needs any of those three things, the plugin's advice is to store state.